For a compact summary of Claude API tokens, with each model's whole-period total on a single line, group the usage report by `model` and send no bucket width:

```
GET /v1/organizations/analytics/usage?group_by[]=model&starting_at=...&ending_at=...
```

Finer questions, such as which key or workspace consumed the tokens, call for grouping by `api_key_id`, `workspace_id`, `service_tier` or `context_window`. Key, workspace and tier breakdowns are not available to Claude Enterprise organizations. The parameter whose absence merges the days in this Usage and Cost Analytics API read is `time_bucket_width`.